`3.0.0-alpha` identifies chart releases of Claude Enterprise MCP tunnels whose upgrade steps come from the Anthropic account team. These releases use different values and image names, so get in touch with the team before creating a token or upgrading. The tunnel's ID, domain, and connectors are preserved through the upgrade. Long calls, however, can be cut while it happens.